Each audit engagement at an accounting firm gets a fresh Slack channel, and an office manager works from a checklist to give Claude the right instructions for that client's industry. In busy season she falls days behind.

Claude's presence in those channels is Claude Tag: a person mentions Claude in a channel, and Claude answers in the thread like a teammate. The manual configuration is what the Claude Tag API removes. With it, the firm's own systems configure the channels and audit them, so the engagement-tracking software can store each channel's instructions at the moment the engagement opens.

The API is available to Claude Enterprise organizations only, and it is in beta. Requests carry `experimental-claude-tag-2026-10-21` in the beta header, which the SDK and the `ant` CLI send for the developer.